**RAG in the Claude Cookbook ticket classifier**

Retrieval-augmented generation (RAG) means retrieving relevant material and adding it to the prompt. The Claude Cookbook classification guide adds it to reduce confusion between similar insurance ticket categories, in three steps. First, all 68 training tickets are converted into vector embeddings with VoyageAI's embedding model. Second, a semantic search finds the 5 training examples most similar to each new ticket, measured by cosine similarity. Third, those examples are included in the classification prompt that is sent to Claude.